Every day a long-short equity manager arrives to a pile of overnight headlines, broker notes and pre-market moves, with no quick way to tell which ones touch her largest holdings.

Anthropic's guide "The AI Investment Firm" describes a morning brief for this problem, one of its use cases for Claude. A scheduled task runs overnight and gathers the market updates that affect the book: news, broker commentary, pre-market moves, portfolio-company updates and model changes. The task then ranks the items by position size and by move, which is what the guide means by a brief ranked by exposure. The result is a single page, delivered before the day starts to whichever channel the team prefers, such as email, Slack or a dashboard. She would begin at the top of that page.